**After a `--contracts` import, what does each tracker entry start out looking like in the integration-management skill?**

Every contract gets its own tracker entry. The skill, part of Anthropic's claude-for-legal corporate-legal plugin, has Claude record the extracted fields: counterparty, type, value, assignment mechanism and tier. The starting status then follows from the tier:

- Tier 4 (auto-assign, tracking only) starts as `no_action`.
- Tier 3 (change of control provisions) starts as `coc_triggered`.
- Tiers 1 and 2 (Required Consents, and other material contracts needing consent) both start as `consent_pending`.
- Contracts whose assignment mechanism could not be determined start as `not_reviewed`.

The tracker itself is the deal's `integration-tracker.yaml` file.